Handling more requests within existing rate limits, and paying less, with only minimal code changes: that was the benefit Anthropic claimed for a set of API changes built around Claude 3.7 Sonnet. Three of them targeted throughput and token usage, namely rate limits that account for the prompt cache, easier management of prompt caching, and a more token-efficient way of calling tools. A new text_editor tool came with them. Every Anthropic API customer could use them from the day of the announcement, March 13, 2025, which Anthropic titled "Token-saving updates on the Anthropic API."